A developer whose agent handles a workflow specific to one domain may want to give it expertise in a form that can be used again. Claude Managed Agents (beta) supports this by letting the developer attach reusable expertise to the agent, with the filesystem as its basis. The feature that provides this filesystem-based expertise for domain-specific workflows is called Skills.